**If I never specify a region for my Managed Agents agent, is it locked to whatever the workspace default was on the day I created it?**

No, nothing is locked at creation. In Claude Managed Agents (beta), an agent with no `inference_geo` value follows the workspace's default inference geo for each model request, using whichever default is in effect when that request is served.

To fix the geo on the agent itself, pin it. Pass `model` as an object and add `inference_geo` beside `id`:

```json
{"id": "claude-opus-5-6", "inference_geo": "us"}
```

The field takes one of two values, `"us"` or `"global"`. It lives in the `model` object in the same way that `speed` and `effort` do.